Naledi, a developer at a film production company, already has a Google client from a website project. Its secret starts with `GOCSPX-`, so she plans to reuse it to let producers log in with Google from Claude Desktop.

She should create a new one. For a Claude Desktop managed MCP server that signs in with Google, the administrator should always create a Google OAuth client of the **Desktop app** type. Google doesn't treat a Desktop-app client secret as confidential, which is why the Enterprise Admin Console accepts it in the **Client secret** field. A Google **Web application** client's secret has the same `GOCSPX-` prefix but is confidential, so the prefix alone doesn't show that a secret is the right kind. With the Desktop app client, Naledi sets **Authorization server** to exactly `["https://accounts.google.com"]` and leaves **Tenant ID** empty.